**Q: My notes say MCP tunnels are "research preview only." Still accurate?**

Half of it is. The release status of MCP tunnels differs by product. On Claude Platform, where they serve apps and agents built with the Messages API or Managed Agents, they're in research preview and you request access. In Claude Enterprise, where they serve your organization's members in claude.ai, they're available, and access comes through your Anthropic account team.

In either product, an MCP tunnel gives Claude a path to a private Model Context Protocol (MCP) server. For your notes, attach the "research preview" label to Claude Platform alone.